**Q: I'm new to all this, so forgive the broad question. If I add the Atlassian MCP plugin to Claude Code, what sorts of everyday things can I get done with it, and do I need to learn a special syntax?**

You give the Atlassian MCP plugin natural language commands, so ordinary sentences work. According to its listing in the Claude marketplace, the plugin lets you search your organization's knowledge base, create and manage issues, manage sprints, access documentation, generate status reports and automate common workflows. These tasks run against your Atlassian Cloud products, which include Jira, Confluence and Compass. A request such as "Create Jira tasks from these meeting notes" is typical of how you would phrase one.